**Q: I'd like to kick off `/autofix-pr` or `/ultrareview` while I'm away from my keyboard. Do they work through Claude Code Remote Control, and what do I tap?**

Both work from mobile and web under two conditions: Claude Code v2.1.345 or later, and feature-flag fetching turned on. Remote Control is the feature that lets the Claude app or claude.ai/code drive a session on your machine. Each command has a selection step:

- **`/autofix-pr`:** select **Start auto-fix** when the app asks. A cloud session starts, and you give your instructions in that cloud session, which runs on cloud infrastructure instead of your machine.
- **`/ultrareview`:** select **Run ultrareview** when Claude Code asks.